A hold on a matter that never went through intake has had no conflicts check, and it has no `_log.yaml` row for tracking `last_refresh`, `next_refresh` or `released`. For that reason, the Litigation Counsel plugin (`litigation-legal`) in anthropics/claude-for-legal instructs Claude not to issue, refresh or release a hold when the matter slug is missing from the log, and to route the user to `/litigation-legal:matter-intake` first. The `/legal-hold` skill calls this rule its conflicts gate and labels it unbypassable.